**Background Bash commands in Claude Code**

A background Bash command in Claude Code is a shell command that runs asynchronously, so the session doesn't wait for it to finish. As soon as the command starts in the background, Claude Code returns a background task ID. Each ID is unique and is used to track the task and retrieve its output. While the process executes, Claude Code can respond to new prompts. The command's output is written to a file, and Claude retrieves it from that file with the Read tool.